`information_schema.tables` is what the `/explore-data` skill of Anthropic's Data Analyst plugin queries to list all tables in a PostgreSQL schema. The pattern selects each table's name and type, filters to the schema named `'public'`, and orders the output by table name. It is one of the skill's schema discovery patterns for use with a connected data warehouse.

```sql
SELECT table_name, table_type
FROM information_schema.tables
WHERE table_schema = 'public'
ORDER BY table_name;
```